Local session endpoints in the Compliance API, which cover sessions run on users' machines, count against only one budget: the shared limit of 600 requests per minute for the parent organization. Remote session endpoints, which cover sessions run in the cloud, count against that shared limit too and carry a second request budget on top of it. The second budget is keyed to the parent organization in the same way as the shared limit.